**When a skill must apply across the organization**

The deciding word is "must." Mandatory standards, security requirements, compliance workflows and coding practices that have to be consistent everywhere in an organization call for a Claude Code skill that a same-named personal or project skill does not displace. Only one distribution method sits at the top priority and overrides both of those on a name match: enterprise deployment through managed settings.